A setup script for a brewery's inventory assistant registers an alert address with Anthropic, keeps only the ID from the reply, and throws the rest away. Now the receiving server has nothing to verify incoming messages with, and fetching the record again doesn't show the missing value.

The value is the `signing_secret` of an organization webhook endpoint, a beta feature on the Claude API. It is a string with the prefix `whsec_`, created with the endpoint, and the receiver uses it to verify each event's signature with any Standard Webhooks library. Only two responses include it: the one that creates the endpoint and the one that replaces the secret.

The brewery can replace the secret and store the new value securely from that response. An Admin API key can make this request. The script should also save `signing_secret` at creation from now on.